The Console quickstart for Claude Managed Agents and the `/claude-api managed-agents-onboard` flow follow one arc of four beats: describe, agent, environment, session. They also hold the same philosophy, "value before credentials". Under it, a developer goes from an idea to a runnable session design before any authentication is requested. In the onboarding flow, credentials are collected once, at session setup.